If the goal is simply for Claude to think harder about a question, with no web searching and no use of integrations, meaning connected services, then the option to choose is extended thinking by itself. Someone debugging code or solving a math problem may want exactly this. Web search draws on the web, and research draws on the web and integrations, so neither matches that wish.